**Q: `Plugin path not found`. Claude Code. Fix?**

The fix depends on where the plugin came from. In the general case, `Plugin path not found: <path>` points to the plugin path that you started the Claude Code session with, so correct that path.

A plugin synced from claude.ai is handled differently. Restart Claude Code first, and then run this command in the new session:

```text
/reload-plugins
```

For synced plugins, keep to that order: the restart comes before `/reload-plugins`.